No access request is required for fast mode, Claude Platform's higher output speed, with Claude Fable 5.2, Claude Mythos 5.2 or Claude Opus 5.5. Each comes with a default fast mode rate limit that applies in the Start, Build and Scale usage tiers. The Evaluation tier is not covered: organizations in it can use fast mode with these three models after moving to Start, Build or Scale.